**Checklist: file handling for an application built on Agent Skills (Python SDK)**

Agent Skills are bundles of instructions, scripts and resources that Claude runs through the code execution tool in the Messages API. Files enter and leave that workflow through the Files API. The items below assume `client = anthropic.Anthropic()`.

- [ ] **Inputs are uploaded first.** A file that a Skill should process is uploaded with the Files API, and the Messages API request points to it with a container upload block.
- [ ] **Outputs are fetched by ID.** A file that a Skill creates is downloaded with the same API, using the `file_id` from the response. IDs resemble `file_011CNha8iCJcU1wXNR6q4V8w`.
- [ ] **Name and size come from metadata.** `client.files.retrieve_metadata` returns an object with `filename` and `size_bytes`, the latter counted in bytes.
- [ ] **Content is written to disk.** `client.files.download` returns an object, and calling `write_to_file` on it saves the file. The metadata's `filename` works as the argument.
- [ ] **Existing files can be reviewed.** Looping over `client.files.list()` visits all files, and each exposes `filename` and `created_at`.
- [ ] **Unneeded files are removed.** `client.files.delete` takes the `file_id` of the file to remove.

The last four items in code:

```python
file_id = "file_011CNha8iCJcU1wXNR6q4V8w"

meta = client.files.retrieve_metadata(file_id=file_id)
print(f"Filename: {meta.filename}, Size: {meta.size_bytes} bytes")

client.files.download(file_id=file_id).write_to_file(meta.filename)

for file in client.files.list():
    print(f"{file.filename} - {file.created_at}")

client.files.delete(file_id=file_id)
```

The deletion is placed last so that the local copy is saved before the file is removed.